Failing presence heartbeats can cut an interactive Claude Code session off from your phone or browser. You recognize this case by the wording of the disconnect, which reports that Claude Code `could not reach the Remote Control server for about 30 minutes`. The fix is a single slash command: enter `/remote-control`, and the session connects to Remote Control again.